# Code review: a font fix that used the wrong design prompt

**Context.** This Python notebook follows the Claude Cookbook guide "Prompting for frontend aesthetics" (October 21, 2025). Its helper `generate_html_with_claude(system_prompt, user_prompt)` streams from `claude-sonnet-5-5` with `client.messages.stream`, extracts the HTML, saves it and opens it. `BASE_SYSTEM_PROMPT` sets the role, tech stack and output format. The ticket asks for better fonts on a landing page and no other changes.

**Submitted**

```python
USER_PROMPT = "Create a SaaS landing page for a project management tool"
generate_html_with_claude(BASE_SYSTEM_PROMPT + "\n\n" + DISTILLED_AESTHETICS_PROMPT, USER_PROMPT)
```

**Comment 1: the joining is correct.** A design prompt is added to the base system prompt after a blank line, and the combined string is the first argument. This same call in the guide's example run finished in 98.2 seconds, wrote a timestamped file to `html_outputs/`, and opened it in the browser.

**Comment 2: the scope is too wide.** `DISTILLED_AESTHETICS_PROMPT` is the full aesthetics prompt, which also directs color, motion and backgrounds. To improve one aspect without changing the others, isolate that dimension with a typography-only prompt.

**Requested change** (the font suggestions and pairing rules are omitted at the `...`)

```python
TYPOGRAPHY_PROMPT = """
<use_interesting_fonts>
Typography instantly signals quality. Avoid using boring, generic fonts.
**Never use:** Inter, Roboto, Open Sans, Lato, default system fonts
...
Pick one distinctive font, use it decisively. Load from Google Fonts. State your choice before coding.
</use_interesting_fonts>
"""

generate_html_with_claude(BASE_SYSTEM_PROMPT + "\n\n" + TYPOGRAPHY_PROMPT, USER_PROMPT)
```

**Comment 3: what to check after rerunning.** The page should contain no Inter, Roboto, Open Sans, Lato or default system font. One distinctive font should carry the design and be loaded from Google Fonts, and the response should name that font before the code begins.